# How to draft a blind teaser with the Investment Banking plugin

The Investment Banking plugin, kept in Anthropic's GitHub repository anthropics/financial-services, includes a command named `/teaser`. It drafts a blind teaser, meaning a one-page company teaser that is anonymous.

**1. Load the plugin.** The plugin's README gives this installation command:

```bash
claude --plugin-dir /path/to/investment-banking
```

The README also offers a second route, which is copying the plugin to your project's `.claude-plugin/` directory.

**2. Run the command.** Its listed form is `/teaser [company]`. The argument is a company name, and the argument hint for the command reads "[company name]".

**3. Know what Claude has been told to do.** The instructions live in plugins/vertical-plugins/investment-banking/commands/teaser.md, and the complete file is short:

```markdown
---
description: Draft an anonymous one-page teaser
argument-hint: "[company name]"
---

Load the `teaser` skill and create a blind teaser for the specified company.

If a company name is provided, use it. Otherwise ask the user for the company details to anonymize.
```

Following this file, Claude is to load the skill called `teaser` and then produce the blind teaser for whichever company was specified.

**4. Be ready to answer if you left out the name.** The last two sentences of the file set up two paths. When you type a company name after `/teaser`, the command has Claude work from that name. When you run `/teaser` with nothing after it, the command has Claude ask you for the company details that should be anonymized.